# Decision guide: will a Public Claude Code link survive your account change?

On Max, Ultra, and Pro plans, you can share a Claude Code cloud or Remote Control session with **Public** visibility, so that anyone who has the link and is signed in to claude.ai may be able to open it. Several changes to your account or to the session affect such a link afterwards. Find the change that you are planning.

| Change after sharing a **Public** link | What happens to the link |
|---|---|
| You move to the Free plan | It stops opening. It opens again, at the same address and with no further step, once you upgrade to Max, Ultra, or Pro. |
| You upgrade your plan to Team or Enterprise | It follows the rules for Enterprise and Team accounts, so earlier recipients may lose access. |
| You move your personal account into an existing organization | It can't be restored. |
| You stop sharing, then share again | The link changes. Copy the current one from **Share** and send it. |
| You delete the session | It can't be restored. |

The second and third rows look alike but end differently. After a plan upgrade, the link is governed by Team and Enterprise rules, where the visibility options are **Private** and **Team** and the audience is members of your claude.ai organization. After a move of a personal account into an organization that already exists, the link is gone for good.

A link is also unrecoverable if the session has become one that can't be shared. When you resend a link that still works, take it from **Share**, because the address in your browser may not match the share link.